When a freshly written Python tool fits none of the existing groups in Anthropic's agent-sdk-workshop library, it can get a group of its own. The developer first wraps it in its own Agent SDK server:

```python
notifications_server = create_sdk_mcp_server(
    name="notifications", version="1.0.0",
    tools=[send_slack_message],
)
```

Next comes a fresh key in the `TOOL_CATALOG` dict, here `"notifications"`, whose value is the tuple `(notifications_server, ["mcp__notifications__send_slack_message"])`. Those two additions to `tool_library.py` create a new tool category.